During a design review at a ski-resort lift-ticket company, someone proposes a "pending" state: if something breaks upstream, an Access Transparency event might show up without its log position and gain one later. The team is about to build a reconciliation queue around that guess.

The Compliance API Activity Feed behaves otherwise. Once the organization's transparency log (beta) exists and while the organization is enrolled, each event is appended to the log before the feed serves it. If a fault stops the feed from obtaining `transparency_log_leaf_index`, the feed delays the event instead of sending it index-less. Nothing is lost: the event is already in the log, and it appears on the feed, index included, once the fault is remediated.

The design should allow for events that arrive late. An event without the index, dated after log creation and inside an enrolled period, is not expected.